A backend developer wants to test whether extra reasoning improves the agent's score on Sierra's benchmark. She reads through the command-line options and finds a way to choose the agent's model but none to turn on thinking or set effort.

She has missed nothing. According to the eval-audit-and-sweep skill's tau2-bench reference, part of the Picking the Right Model workshop in anthropics/cwc-workshops, tau2's CLI only exposes `--agent-llm` for the agent model. Extended thinking and effort, the two inference parameters that the workshop's sweep varies, therefore have to be injected by patching tau2's code. The file to edit is `src/tau2/agent/llm_agent.py`, where the agent-side completion call lives inside `_generate_next_message`. The skill adds a helper there that reads two environment variables, `TAU2_AGENT_THINKING` and `TAU2_AGENT_EFFORT`, and merges their values into the keyword arguments of the call.